Voice dictation in Claude Code converts speech to prompt text without drawing on a user's Claude allowance for the transcription step. Transcribing audio consumes no Claude messages and no tokens. It also does not count toward the limits that the `/usage` command displays. The feature is enabled with `/voice` and requires authenticating with a Claude.ai account.